With one Claude Platform workspace already running under Enterprise Frontier Safeguards (EFS, in beta), the developer of a crop-planning assistant for a farm cooperative wonders whether anything must be configured for the organization as a whole. The cooperative plans six regional workspaces next season, each created by a different person.

Part four of the five-part EFS setup is a policy for new workspaces, and it is optional. An organization can skip it and turn on EFS one workspace at a time. It fits an organization that wants each new workspace to use EFS controls, because the settings are selected once, organization-wide.

For six workspaces and six creators, the policy suits the cooperative. The developer opens the Data retention page in the Claude Console, selects **Organization** at the top, and fills in **Policy for new workspaces**. Any bucket or key it requires must be added or registered beforehand.